**A spec asserting on `client.auth_token` now gets `nil`. Did the Ruby gem lose my token?**

*CI exports both the key and the token variables, and the spec builds the client without arguments.*

This is intended. In the Anthropic Ruby SDK release for Claude API version `2026-10-21`, a client holds one credential. When you pass none and both `ANTHROPIC_API_KEY` and `ANTHROPIC_AUTH_TOKEN` are set, the key comes first, so it is used and `client.auth_token` is `nil`.

Look at standard error in the CI output. The SDK reports the choice through `Kernel#warn`, once for each process:

```text
Anthropic: ANTHROPIC_API_KEY and ANTHROPIC_AUTH_TOKEN are both set. Using ANTHROPIC_API_KEY.
```

Unsetting the variable you don't use silences it. For a spec that exercises the token, unset `ANTHROPIC_API_KEY`.